A developer building a bookkeeping assistant on the Claude API wants to give Claude a one-off nudge partway through a long job: "tell the accountant what you're doing." The nudge should apply at that point in the job and then lapse.

A turn-scoped system message fits this need. It is an instruction that lasts until the next user message. The developer appends it to the `messages` list with the role `system` and a `clear_at` field. In Python:

```python
messages.append(
    {
        "role": "system",
        "content": "Say in a few words what you're doing, then continue.",
        "clear_at": "next_user_message",
    }
)
```

The value `"next_user_message"` sets the point at which the instruction stops applying. Anthropic's beta example for reminding a quiet agent uses this shape with `claude-opus-5-6`. It calls `client.beta.messages.create` with `mid-conversation-system-clear-at-2026-08-21` and `thinking-display-updates-2026-08-18` in the `betas` list.